**The rule behind `user_profile_already_linked`**

`user_profile_already_linked` is what Claude Platform OAuth linked billing (beta) returns when a link would break its connection limit. A connection records that a customer's Claude organization is tied to one of the app's user profiles. The limit applies from both ends: a customer's organization holds only one connection to a given app at a time, and each user profile of that app likewise holds only one. When the error comes back, no new connection has been made.